**Worked Example: Taking a Payment Flow from Review to Handoff**

Suppose a designer has drafted a payment flow in Figma and has the Design plugin from `anthropics/knowledge-work-plugins` installed. Four of the plugin's slash commands, the workflows that a user invokes explicitly, apply to this job. The order below is one possible sequence.

She begins by asking for feedback:

```
/critique
```

A Figma link, a screenshot or a description would each serve as input. The response is structured feedback on usability, visual hierarchy, consistency and accessibility. With the Figma MCP connector, which links Claude to Figma, the design can be pulled in directly.

Next come the error messages:

```
/ux-copy error messages for payment flow
```

This returns copy suited to the context, together with tone guidance, alternatives and localization notes. The same command writes or reviews microcopy, empty states and onboarding flows, and a connected knowledge base adds brand voice guidelines.

For a dedicated accessibility audit, she types:

```
/accessibility
```

After she shares the design or a URL, she receives a WCAG 2.1 AA compliance report that lists specific issues, their severity and remediation steps. The audit covers WCAG compliance, color contrast, screen reader and keyboard navigation.

The last step prepares the work for developers:

```
/handoff
```

From her Figma link, the command generates a spec with measurements, design tokens, component states, interaction notes and edge cases. A description or screenshot would also work, but exact measurements and tokens come from the Figma MCP.